A student's first week on an inherited clinic case is planned around three kinds of priority. One is a specific action, such as calling the client within 48 hours of taking the case. One is deadline-driven, such as revising and filing an answer to an eviction complaint, and one closes a knowledge gap. Before the memo reaches that student, professor review adds the "Professor's flags for incoming student". Both parts are defined in the memo template of `/semester-handoff`, a skill in Anthropic's legal-clinic plugin.